After storing a customer's GitHub credential, the builder of a changelog-digest newsletter starts a run of her agent and realizes she never told that run which credential to use. The agent definition has no place for it.

The link is made when the session is created. In Claude Managed Agents (beta), a vault holds credentials for MCP server URLs (servers that supply tools to the agent), and the Anthropic Java SDK attaches one or more vaults with `.addVaultId(...)` on `SessionCreateParams.builder()`:

```java
var session = client.beta().sessions().create(SessionCreateParams.builder()
    .agent(agent.id())
    .environmentId(environment.id())
    .asyncTools(BetaManagedAgentsSessionAsyncToolsEnabledParams.builder().build())
    .addVaultId(vault.id())
    .build());
```

The vault should contain credentials for the MCP server URL that the agent declares, such as `https://api.githubcopilot.com/mcp/`. Her agent stays the same for every subscriber; only the vault ID changes from session to session.